**Troubleshooting: Claude Code isn't following its configuration**

Claude Code 2.1.359, dated January 5, 2027, added diagnostics for these symptoms.

**A rule file loads for every file, or seems not to load.** Run `/status`. The release added a warning for rule files whose frontmatter has an unclosed quote or another broken line, or whose `paths` contain an unclosed bracket or brace. It also added warnings for UTF-16 files: at startup and in `/status` for CLAUDE.md and rules, in `/status` for skills and agents.

**Managed `sandbox` settings have no effect.** Both `/status` and `claude doctor` gained a warning for managed `sandbox` settings that don't count because another managed source comes first.

**A web search rule never triggers.** Deny and ask rules in the form `WebSearch(some words)` are not matched by permission checks, and a startup warning was added for them. Use plain `WebSearch`, which covers all searches.

**A tool call ran despite a `PreToolUse` hook.** The hook may have ended with an error and therefore not blocked the call. Claude Desktop and VS Code gained a warning for this. For timing questions, the OpenTelemetry event `hook_execution_complete` gained `hook_durations`.

**The session uses your personal login or API key.** Claude Code may be unable to see your Enterprise Admin Console sign-in; a locked Keychain is one cause, and the release added a warning. It also delivered admin console instructions and MCP servers to the terminal, for organizations with their own model provider that a terminal can use.

**A scripted run changed models.** With `claude -p --output-format json`, read `model_fallbacks`. It names both models and the reason when the main conversation switches after an error or a flagged message.